**How to Get Started with the Intuit TurboTax Plugin for Claude**

The Claude marketplace lists an Intuit TurboTax plugin, presented as a way to "estimate tax refunds and connect with live tax experts." These steps follow the path that its listing describes.

1. **Find the listing.** It is at https://claude.com/marketplace/plugins/intuit-turbotax and carries an "Add to Claude" link that opens in a new tab.

2. **Know what connecting commits you to.** By connecting the plugin, you agree to the Intuit TurboTax Terms of Service (https://www.intuit.com/legal/terms/en-us/turbotax/online-license/) and you acknowledge Intuit's Global Privacy Statement (https://www.intuit.com/privacy/statement/). The two documents are treated differently: the terms are agreed to, and the privacy statement is acknowledged. Both follow from the act of connecting.

3. **Begin with the estimator.** The listing points new users to a simple tax estimator, which it says walks you through the information you need.

4. **Watch the figure as you work.** According to the listing, you see your refund or the amount you owe as you go through the estimator.

5. **Bring in a professional when you want one.** The listing puts it this way: "When you're ready for expert help, connect with trusted tax pros." The timing is left to you, and the listing places this step after the estimator.